While an agent on the Claude API is working, a developer might save new changes to a file that Claude read earlier. A write from Claude at that point would rest on an outdated view of the file. Bash offers no way to guarantee that such a write is refused. A dedicated `edit` tool can refuse it, by rejecting writes to any file modified since Claude's last read; this safeguard is called a staleness check.